Organization owners and Claude Tag admins are the roles that can create a Bundle, the named set of access (connectors, repositories, plugins, credentials, domains) that Claude uses in Slack. They can create it in claude.ai. Deletion has a firm limit: they can delete a Bundle only in claude.ai. The Claude Tag API, in beta for Claude Enterprise organizations only, is used to attach a Bundle, detach it and change parts of it.